A real-estate listings company runs a tool that drafts property descriptions with Claude on Amazon Bedrock, calling the `bedrock-runtime` endpoint, which serves the `InvokeModel` and `Converse` APIs. A newly hired developer is assembling an onboarding reading list for the team and wants AWS's own write-up from when Claude Sonnet 4.5 arrived on Bedrock. So far the list holds only a coworker's screenshot with no link.

The item to cite is a post on the AWS blog. AWS announced the model there under the title "Introducing Claude Sonnet 4.5 in Amazon Bedrock". Its address is:

https://aws.amazon.com/blogs/aws/introducing-claude-sonnet-4-5-in-amazon-bedrock-anthropics-most-intelligent-model-best-for-coding-and-complex-agents/

Because AWS published it, the entry belongs with the team's AWS references, and the developer can swap the screenshot for the title and this link.